**Will my scheduled deployments carry over unchanged from hosted Claude Managed Agents to a self-hosted server, and will they always fire on time?**

Don't count on either. Scheduled deployments have extra limits on a self-hosted Claude Managed Agents server, and there are two things to review.

The first is what a scheduled deployment can use, since the self-hosted server restricts this further. Compare each deployment's needs with those limits before you move it. The second is timing: runs can be late, and they can be skipped. Learn when that happens on your server, particularly for any job whose design assumes that every scheduled run takes place at its exact time.